**Leftover files from a deleted Desktop scheduled task**

After you delete a local scheduled task in Claude Code Desktop, its prompt file is still on your machine, because Desktop does not clear the folder containing the task's `SKILL.md`. A full cleanup requires removing that folder by hand. Its location depends on one variable:

```
CLAUDE_CONFIG_DIR not set:  ~/.claude/scheduled-tasks/<task-name>/
CLAUDE_CONFIG_DIR set:      scheduled-tasks/<task-name>/ under that directory
```

Replace `<task-name>` with the name of the task that you deleted.